# Code review: a deploy script for Claude apps gateway on ECS Fargate

The script under review deploys Claude apps gateway, the private endpoint through which Claude Code reaches Amazon Bedrock. The comments compare it with Anthropic's AWS example, itself a starting point for customer-managed infrastructure rather than a supported production deployment.

```bash
aws logs create-log-group --log-group-name /ecs/claude-gateway

aws elbv2 create-listener --load-balancer-arn "$ALB_ARN" \
  --protocol HTTPS --port 443 \
  --certificates CertificateArn=<your-acm-certificate-arn> \
  --default-actions Type=forward,TargetGroupArn="$TG_ARN"

aws ecs create-service --cluster claude-gateway --service-name claude-gateway \
  --task-definition claude-gateway --desired-count 1 --launch-type FARGATE \
  --network-configuration "awsvpcConfiguration={subnets=[$(echo $PRIVATE_SUBNETS | tr ' ' ',')],securityGroups=[$GW_SG],assignPublicIp=DISABLED}" \
  --load-balancers "targetGroupArn=$TG_ARN,containerName=gateway,containerPort=8080"
```

**No retention.** Creating the group doesn't set an expiry, so CloudWatch would hold these logs forever. Add `aws logs put-retention-policy --log-group-name /ecs/claude-gateway --retention-in-days 90` and align the number with your audit retention policy.

**No TLS policy.** This listener falls back to `ELBSecurityPolicy-2016-08`, which accepts TLS 1.0/1.1. Add `--ssl-policy ELBSecurityPolicy-TLS13-1-2-2021-06` for a modern floor.

**Two service flags missing.** The launch type, count and `assignPublicIp=DISABLED` match the example. Add `--health-check-grace-period-seconds 60` and `--deployment-configuration "deploymentCircuitBreaker={enable=true,rollback=true}"`, which rolls back a deployment when its tasks fail repeatedly.

**Incomplete secrets.** The task definition's container has this array:

```json
"secrets": [
  { "name": "GATEWAY_JWT_SECRET", "valueFrom": "<gateway-jwt-secret ARN>" },
  { "name": "OIDC_CLIENT_SECRET", "valueFrom": "<gateway-oidc-client-secret ARN>" }
]
```

Referencing AWS Secrets Manager secrets by ARN is correct, but the gateway uses three. Add `GATEWAY_POSTGRES_URL` with the ARN of `gateway-postgres-url`.